**We have a pile of AI tools to register. I assumed I could paste in a one-line description of each and `/ai-inventory` would just assign the EU AI Act role and tier in the background. Is that how it works?**

No. The `/ai-inventory` skill in the ai-governance-legal plugin, from Anthropic's claude-for-legal repository, instructs Claude never to classify an AI system silently. Its guardrail reads: "The classification walk-through must be visible; do not auto-classify from a system description." Classifying here means setting the system's role (such as provider or deployer) and its risk tier (such as `high_risk` or `minimal`). A description like "Filters inbound CVs against job criteria" is therefore not meant to produce a tier unseen. For an existing record, `classify <id>` runs the walk-through in front of you and updates role, tier, `role_basis` and `tier_basis`.